`stream.finalMessage()` resolves to the whole message after a response has been streamed with the Claude TypeScript SDK. The order is: open the stream through `client.messages.stream()` with `model`, `max_tokens` and `messages`, iterate over its events using `for await`, then await the method. Usage figures such as `usage.output_tokens` sit on the returned object.

```typescript
import Anthropic from "@anthropic-ai/sdk";
const client = new Anthropic();

const stream = client.messages.stream({
  model: "claude-opus-5-6",
  max_tokens: 64000,
  messages: [{ role: "user", content: "Explain tides" }],
});
for await (const event of stream) {
  // handle each event
}
const finalMessage = await stream.finalMessage();
console.log(finalMessage.usage.output_tokens);
```